# Delegation on Claude Opus 5 in the Claude Agent SDK

A subagent in the Claude Agent SDK is a separate agent instance that the main agent spawns through the Agent tool to handle a focused subtask. Claude chooses when to spawn one and how many. Claude Opus 5 hands work to subagents more readily than earlier models do, which makes Opus 5 queries the ones where the three subagent limits matter most:

- **Depth:** the environment variable `CLAUDE_CODE_MAX_SUBAGENT_SPAWN_DEPTH`
- **Concurrency:** the environment variable `CLAUDE_CODE_MAX_CONCURRENT_SUBAGENTS`
- **Spend:** the query option `maxBudgetUsd` in TypeScript or `max_budget_usd` in Python

Rely on these limits from TypeScript SDK v0.3.219 or Python SDK v0.2.127 onward. On earlier releases, some are missing or default differently.

The system prompt determines whether Opus 5 receives any built-in guidance about delegating. With the `claude_code` preset and Opus 5 as the model, Claude Code adds a line to its system prompt that tells Claude not to call the Agent tool unless it's asked to. The tool itself is not removed and stays available.

A custom system prompt, or no `systemPrompt` at all, changes this. Claude Code doesn't build its system prompt in those cases, so the line is absent. The Opus 5 prompting guide has a delegation instruction that can go in any prompt, and developers in this position should add it to their own.

Both instructions are guidance only. The preset's line and the guide's instruction steer Claude, whereas the depth, concurrency and spend limits are enforced by Claude Code however Claude decides to delegate. An Opus 5 query should therefore have the limits set as well as an instruction.